An app that offers AI Companion Query, the AI Q&A feature in Zoom meetings, may have a legal notice to show its user. In the Zoom Meeting SDK for Windows, as the partner-built Zoom plugin of Anthropic's knowledge-work-plugins repository documents it, the text comes from `GetAICompanionQueryLegalNoticesPrompt()` and `GetAICompanionQueryLegalNoticesExplained()`, both returning `const zchar_t*`. The app fetches and displays that text only if a notice is available. It learns this by passing a bool to be filled in by a check on the `IMeetingAICompanionQueryHelper`:

```cpp
bool isAvailable = false;
queryHelper->IsAICompanionQueryLegalNoticeAvailable(isAvailable);
```